`chatSessionRetentionDays` and `taskSessionRetentionDays` delete inactive chats and tasks in Claude Desktop's third-party mode, but not everything idle is removed. They keep, for example:

- sessions running or on screen in the active window
- sessions under another computer login or organization ID
- unlisted background tasks
- a task's artifacts
- chats and tasks of a project used in the period or with a scheduled task on
- that scheduled task's runs, but only while the project coordinator is on and can run

The list gives examples and is not complete.